The operations lead at an architecture firm wants Claude to leave certain tagged spreadsheets, slide decks and messages alone, and she wants to know what steps that takes.

The feature is label blocking in Claude Enterprise, and an Owner sets it up. The Owner connects the firm's Microsoft Entra tenant in Organization settings and then picks which Microsoft Purview sensitivity labels to block. These labels are the classification the firm already applies to files and email. After that, Claude won't act on files and email carrying those labels in the Microsoft 365 connector or in Claude for Excel, PowerPoint, Word, and Outlook.

She should not treat the block as complete. Anthropic says that label blocking depends on the labels Microsoft reports and doesn't cover all files or surfaces, and it points customers to the Help Center to review the limitations.